**Dismiss session** is the menu command for dismissing a mistaken risk detection flag in Claude Managed Agents. An administrator finds the flagged session's row, opens the menu (⋯) on that row, and clicks **Dismiss session**. The action is irreversible: once a session has been dismissed, the dismissal can't be undone.